**Q: Archive usually means a soft delete that I can restore later. Same for agents in Claude Managed Agents? I'd like to tidy our list.**

No, it is permanent here. `POST /v1/agents/{id}/archive` moves an agent to its terminal lifecycle state, and there is no unarchive operation to bring it back. Agents have no delete operation either, so archived is where an agent's life ends.

Once archived, the agent is read-only. Sessions that already exist continue to run, but new sessions cannot reference it. Any application that starts sessions with that agent's ID loses the ability to do so for good. Never archive a production agent as routine cleanup, and confirm that nothing still creates sessions from an agent before you archive it.